**Three files, three owners: which part of the request does each belong in?**

*My Claude API coding tool has our own locked rules file, a spec the user hands over, and whatever `CLAUDE.md` is in the cloned repo.*

Decide by control and trust:

- **Your rules file:** if nobody but you can change it, a system message is allowed.
- **The user's spec:** they expect Claude to follow it, so it can go in a user message.
- **The repo's `CLAUDE.md`:** if others can change it and your user wouldn't expect Claude to trust it, its only place is a `tool_result` block, the block that returns a tool's output. This applies from the very first version, not only to updates.

An `AGENTS.md` or stored memory under those same conditions falls in the third group.